**I only have our child organization's UUID, not the `org_...` thing. Can my parent key still fetch that child's Access Transparency log?**

Yes. On Anthropic's transparency log endpoints (beta, part of the Compliance API), the `organization_id` query parameter takes either the `org_...` tagged ID or the UUID:

```bash
curl --fail-with-body -sS \
  "https://api.anthropic.com/v1/compliance/transparency_log/checkpoint?organization_id=$CHILD_ORG_UUID" \
  -H "x-api-key: $ANTHROPIC_COMPLIANCE_ACCESS_KEY" \
  -H "anthropic-version: 2026-10-21"
```

A request reads exactly one organization's log. A parent-organization key must therefore name one enrolled child every time, and leaving the parameter out returns `400`. A malformed value returns `400` as well. Organization-level keys may skip `organization_id`, but when they send it, it has to name the key's own organization.